The `metadata` object of the Claude Messages API is where a developer can pass user IDs to Anthropic. Sending them is optional and the choice is left to the developer. When IDs are provided, Anthropic can pinpoint violations more precisely. One condition goes with the practice: any ID that is passed should be cryptographically hashed, which helps protect the privacy of end users.